SEP-2322, a Model Context Protocol (MCP) proposal created 2026-02-03, optimizes for ephemeral tools, which accumulate no server-side state, while continuing to support persistent tools, which do accumulate it and generally already require a persistent storage layer. Its mechanism for server requests within a client request has a slightly different workflow for each kind of tool. The persistent workflow leverages Tasks, and both workflows use the same data structures. The proposal is Final and preserved as history, with the current specification authoritative.